# Worked example: reading the INC-2003 thread in oncall-kit

Anthropic's oncall-kit repository on GitHub (`anthropics/oncall-kit`) keeps made-up incident threads as test fixtures in `test-fixtures/corpus/threads/`. One of them, `INC-2003.md`, opens with the heading "INC-2003 — 2026-05-12 (FICTIONAL — test fixture)", so its events, responder and date belong to an invented scenario and not to a real outage. The thread follows one on-call responder, Dan Kovac, through a continuous integration (CI) alert.

1. **Alert.** At 08:31 on 2026-05-12, `alerts-bot` reports that `ci-flaky-test` is firing and points readers to #ci-alerts. Dan Kovac replies "on it."
2. **Scoping.** He compares the failure rate by pipeline over 6 hours against the previous day with this query:

```
sum(ci.test.failures) by (pipeline)
```

3. **Timeline check.** Next he looks at the releases feed and at merges to `ci/` paths in the last 2 hours.
4. **Log reading.** He pulls one full failure log from the log store and describes himself as "reading it honestly, not just the summary."
5. **Root cause.** His conclusion is that a single test is flaking on spot runners because of resource contention.
6. **Fix.** The test gets a temporary skip with an expiry, and the matter is routed to the owner.
7. **Resolution.** In a message marked +25m, he reports that metrics are back to baseline and resolves the incident.

Taken in order, the fictional thread moves from scoping to root cause, then to a fix and resolution, with every message after the bot's alert written by the same responder.